**Q: I had it in my head that extended thinking debuted with Claude Opus 4 and Claude Sonnet 4. Was there an earlier model with it?**

There was. Claude Sonnet 3.7 launched on February 24, 2025, about three months before the Claude 4 models, and it could either produce near-instant responses or show its extended thinking step by step. Anthropic presented this as a single model with two ways to think.

Claude Opus 4 and Claude Sonnet 4 arrived on May 22, 2025, and they also had extended thinking capabilities. The order was Claude Sonnet 3.7 in February 2025, followed by the two Claude 4 models in May 2025.